**Q: After the cause is found, does Claude for Manufacturing do anything about stopping the same failure next time?**

Once a diagnosis lands, the breakdown-diagnosis skill in Anthropic's Claude for Manufacturing plugin drafts a specific PM (preventive maintenance) interval or procedure change for that asset and that failure mode. The draft goes to the maintenance planner. The skill's example is a bearing that failed from misalignment at 1,400 hours, where the interval or procedure should probably change.

Without the current PM plan, the step stays but becomes a recommendation that first asks what today's interval is. The skill says this loop almost never gets closed today, because the person diagnosing is not the person who owns the PM schedule. It treats closing it as the reactive-to-proactive step and as core behaviour.